**We switched to a smaller Claude model and kept the old `effort` value. Did we skip something?** *Most of our bill is thinking and tool calls, and our eval scores had room to spare.*

Two things, probably. For a Claude API workload with that profile, and with headroom in the eval, the sequence starts with lowering `effort` on the model that you already run. Next, check whether a newer model exists in the same tier. Dropping a tier comes after those, and it brings a step of its own: sweep `effort` again on the new model instead of carrying the old value over.

Each reduction trades capability directly for cost. Move one notch at a time, rerun the eval after every notch, and revert any step that saves money but gives back accuracy.